To find out how much profit a business made over the past month, the past quarter or the whole year, a FreshBooks user does not have to run a report or search a dashboard. The user can ask Claude and receive revenue, expenses and profit broken out. The Claude marketplace listing for the FreshBooks connector describes this under the heading "Know Your Profitability, On Demand".